**When Claude Tag does something in Slack or GitHub, whose account is it actually using?**

It uses its own. Claude Tag, the second generation of the Claude app in Slack, acts through what is called the agent identity, which is the set of service accounts that Claude works with. That set has three parts. In Slack, Claude acts as the Claude app. On code, it acts as the Claude GitHub App. For every other tool, it uses the credentials that an admin provisions for it.

One-to-one DMs with Claude are an exception: they use your own account instead of the agent identity. Claude can also use the personal connectors on your claude.ai account in a channel for your own tasks, after you allow it.